**"Creating tunnel tokens is turned off for this organization"**

An Owner can see this message in claude.ai when working with MCP tunnels in Claude Enterprise. It appears because both kinds of tunnel token, connect tokens and setup tokens, follow the organization's setting for allowing new API keys. Ask your Anthropic account team how to allow new API keys. Tokens that already exist keep working until they expire, so raise the question before a connect token reaches its expiry.